An incident that touches your organization can lead Anthropic staff to open some of your Claude Platform content as they investigate it. With Access Transparency enabled, a human view of covered content is written to your Compliance API Activity Feed along with a code that states its purpose. For a view made while investigating an incident affecting your organization, the `reason_code` field reads `incident_response`.